A master's student in atmospheric physics uses Claude on his own account. His thesis proposal is due next month, and he wants structured help deciding which of three questions is worth pursuing.

The Scientific Problem Selection skill suits this, since it helps scientists assess the likelihood of success against the potential impact of research directions. An individual Claude user adds it in Claude.ai in three steps:

1. Download the ZIP file for the scientific-problem-selection skill.
2. Open skills in Claude and select Add.
3. Choose the upload option, then select the skill zip file.

If skills or the Add option isn't visible at step 2, he should search Settings for "Code execution" and make sure it is on. Someone on a Team or Enterprise plan who hits that problem contacts their team admin.